**Q: Typing a follow-up while Claude Code is in the middle of a tool call. Enter or Esc, if my PostToolUse hooks need to run?**

Use `Enter`. A message queued with `Enter` doesn't interrupt the turn, so your `PostToolUse` hooks (the ones Claude Code runs after a tool completes) keep their usual `timeout`. `Esc` is the wrong key for this, because it cancels the hooks at once.

When the hooks have to run, send the message with `Enter` or `Ctrl+Enter`. The second option is tighter: if `Ctrl+Enter` ends the turn and the running tool finishes, the hooks have 10 seconds, and in some cases the key acts as `Esc` for them, for example when background tasks are disabled.